A lawyer who used to handle only acquisitions has been handed responsibility for board matters too, and her company has decided to be more cautious in deals. She wants her tools to reflect both shifts.

Two parts of the practice profile in the corporate-legal plugin (Anthropic's claude-for-legal repository) apply, and `/corporate-legal:customize` adjusts them one change at a time. The first is Active modules, which records which of four practice areas are on: M&A, Board & Secretary, Public Company and Entity Management. Switching a module on or off changes which skills prompt for setup, so she would turn on Board & Secretary. The second is Risk posture, which takes one of three values: conservative, middle or aggressive. The posture bears on diligence materiality and on the scope of disclosure schedules.